Several attachments and a written question do not have to be split across turns when a Rust program calls the Claude API. They can sit side by side in one array:

```rust
let question = MessageParam::user([
    ImageBlockParam::from_url("https://example.com/photo.jpg").into(),
    ImageBlockParam::from_base64("iVBORw0KGgo=", Base64ImageSourceMediaType::Png).into(),
    DocumentBlockParam::from_file_id("file_abc123").into(),
    ContentBlockParam::text("How do these compare?"),
]);
```

Notice the difference among the entries: the two images and the document each finish with `.into()`, while the text goes in unchanged. The function that turns this array into a single user message is `MessageParam::user` in the beta Anthropic Rust SDK.